Twice a year, a city guidebook publisher refreshes 800 restaurant blurbs from the restaurants' own websites. Its developer submits the work through the Message Batches API but downloads every page first with a script, assuming that bulk jobs cannot reach the web or would pay extra for it.

Neither assumption holds. Requests in the Message Batches API can include the web fetch tool, which retrieves full content from webpages and PDFs. Batch web fetch tool calls are priced the same as those in regular Messages API requests, where fetching has no additional charge beyond standard token costs. Each request lists the tool in `tools`:

```json
{ "type": "web_fetch_20250910", "name": "web_fetch", "max_uses": 5 }
```

The restaurant's URL belongs in the user message, because the tool cannot fetch a URL that appears only in the system prompt or in Claude's own output.